# How Agent Proxy signs AWS requests for Claude Tag

Reaching AWS through Claude Tag's federated agent access takes two stages. The first is sign-in, where Claude's identity token is exchanged through `AssumeRoleWithWebIdentity` for the role's credentials. In the second, Agent Proxy signs each request with those credentials.

Signing can fail after a good sign-in. Claude then receives HTTP 502 with a reason beginning `injection failed ("<connection name>")`, and CloudTrail shows either a successful event or nothing new, because earlier credentials were reused. The request was never sent to AWS. The failure tends to follow one kind of request, such as every S3 upload, and the remainder of the reason identifies one of four causes: a hostname lacking a usable region, a public AWS page, a large non-S3 request without a content hash, or an S3 upload with signed chunks. Three of these come from what the proxy needs in order to sign.

**The hostname.** Agent Proxy derives the service and signing region from it. Apart from certain services signed with no region, the region has to be the final label before `amazonaws.com`, as in `service.region.amazonaws.com` or `api.ecr.us-east-1.amazonaws.com`. Using the regional endpoint, with that host in the connection's **Allowed hosts**, resolves this.

**The body hash.** Without an `x-amz-content-sha256` header, the proxy hashes the body itself and refuses anything over 1 MB (1,048,576 bytes). The AWS CLI and SDKs supply the header for S3 and usually omit it for other services.

**The upload form.** Default uploads from the CLI and SDKs are signed, including chunked uploads with a checksum trailer. Uploads whose chunks the client signs individually are not, and the reason reads `chunked signing (<mode>) is not supported through the proxy`. The CLI and SDKs produce that form only when the profile has payload signing turned on.